**Q: What goes in the URL when deleting a Claude plugin by API? The plugin's name?**

Put the Plugin's ID there, not its name. The Delete Plugin endpoint of the Plugins API, available to Claude Enterprise organizations, has a single path parameter, `plugin_id`. It is a string, and a Plugin ID is prefixed `plugin_`, as in `plugin_01JyHfbRkZvD1gW7oTqXc3Ne`. The request line then reads:

```
DELETE /v1/organizations/plugins/plugin_01JyHfbRkZvD1gW7oTqXc3Ne
```

If the value in your script doesn't begin with `plugin_`, it is not a Plugin ID. Confirm that the ID belongs to the Plugin you mean before sending the call, because the deletion is permanent and removes every version that the Plugin holds.